Arjun's batch of code-review jobs includes one that keeps failing. It sends the token from a paused reply together with the blocks returned so far, gets HTTP 400, and his retry loop sends the same request again and again.

The value of `error.details.error_code` is `resumption_token_unusable`. The beta Claude Messages API uses this code when the request could not continue from `resumption.token`.

The way forward is a new turn. Arjun removes the token and the blocks he appended, then sends the request. If the job runs on a Thread, he creates a new Thread instead. Resending the same request is the right response to a different code, `resumption_token_check_unavailable` (HTTP 529), where the server temporarily cannot check the token and the token stays usable.